**Editor's corrections to an internal wiki draft on Claude API limits**

*Draft: "Managed Agents calls come out of our Messages API allowance."*
Correction: Claude Managed Agents endpoints have their own per-organization limits. Read endpoints such as retrieve, list, and stream allow 1,200 requests per minute. Create endpoints, such as those for agents, sessions, and environments, allow 300.

*Draft: "Files API downloads and uploads are limited separately."*
Correction: one per-organization limit spans upload, list, retrieve, download, and delete. It is also distinct from the Messages API rate limits.

*Draft: "Split fast mode traffic between Opus 5.6 and Opus 5.5 to double capacity."*
Correction: fast mode (`speed: "fast"`) on Claude Opus 5.6 and Claude Opus 5.5 draws on one shared rate limit on platforms where both have fast mode. Add that fast mode is in research preview for Claude Opus 5.

*Draft: "Always file an access request before using fast mode."*
Correction: some models carry a default fast mode rate limit for the usage tiers that qualify, and these need no request. Look up the limits on the Claude Console's Rate limits page, and follow usage through the `anthropic-fast-*` response headers.

*Draft: "Scale tier is the end of the road for batches."*
Correction: on Scale, the Message Batches API allows 4,000 requests per minute, 500,000 batch requests (the parts of a batch) in the processing queue, and 100,000 per batch. Higher limits can be requested by contacting sales through `platform.claude.com/spending/rate-limits`. On Claude Models on Google Cloud (Anthropic managed) and Claude Platform on AWS, use **Request higher limits** on that page if it is shown.